The `k12-lesson-plan-creation` skill in anthropics/k12-teacher-skills keeps lessons light on materials. Its default kit is what every classroom has (board, projector, paper) plus the pages the lesson ships. A separate printable or manipulative earns its place only when the activity genuinely needs it, and the skill notes that the same thinking work on the worksheet usually serves. When a printable such as cards, mats or a template does earn it, the printable ships with the lesson package. Equipment that a classroom owns is simply listed.